Clients with strict content analysis requirements were a good match for Anthropic's emphasis on data ethics and governance, and Claude's multi-task learning benchmark performance and reasoning capabilities proved superior for the use cases at hand. Anthropic's case study gives these as the reasons why, following an extensive evaluation, Claude was chosen by Quillit, the qualitative market research product developed by Civicom.